A paralegal set up a Slack connection for her contracts assistant, yet the status list shows a white circle beside it instead of a check mark. She asks why.

The cold-start-interview skill of the commercial-legal plugin, in Anthropic's anthropics/claude-for-legal repository, sets a rule for probing integrations. Claude is told to report ✓ only if an MCP tool call, a real call through the connector, actually succeeded. A connector that is configured but untested should be marked ⚪, with a one-line how-to for confirming it. The skill forbids reporting ✓ from `.mcp.json` declarations alone, because that "misleads users into thinking something is wired up when it isn't."

Her ⚪ therefore means configured but untested. She can follow the one-line how-to, and she can re-probe with `/commercial-legal:cold-start-interview --check-integrations`.